Jury ballots at a film festival are tallied by Claude Sonnet 5.5, with JSON requested in the prompt because structured outputs (schema-matched response text) aren't available to this tool. Replies mix working with JSON, and the developer needs dependable extraction.

The method is to keep the last JSON value. The tool reads only `text` blocks and treats `stop_reason` `"max_tokens"` as failed. It tries a parse at each `{` or `[`. After a success it continues from that value's end, so nested values aren't counted separately. In Python:

```python
import json

def last_json_value(text):
    decoder = json.JSONDecoder()
    last, i = None, 0
    while i < len(text):
        if text[i] in "{[":
            try:
                last, i = decoder.raw_decode(text, i)
                continue
            except json.JSONDecodeError:
                pass
        i += 1
    return last
```

The tool then checks for the expected fields and retries once if they're missing. In testing, this made nearly every response usable without changing accuracy. Answers made of several consecutive values need the last run of values kept instead.